**`organization_ids[]` as the companion of a project filter**

`organization_ids[]` normally narrows the Claude Compliance API's remote session list (Claude Enterprise) to chosen organizations and may be left off. It becomes mandatory when a Compliance Access Key reads several organizations and the request uses `project_ids[]`, the filter for new-projects-experience projects. Supply one value only, the project's `organization_uuid`; covering more organizations returns a 400.

```bash
curl --fail-with-body -sS -G \
  "https://api.anthropic.com/v1/compliance/apps/sessions/remote" \
  -H "x-api-key: $ANTHROPIC_COMPLIANCE_ACCESS_KEY" \
  -H "anthropic-version: 2026-10-21" \
  --data-urlencode "organization_ids[]=91012d09-e48b-438e-a489-1bebfd8fa6f9" \
  --data-urlencode "project_ids[]=chan_01Hq7ZkXw3Tn5vB8mRc2LdPy"
```